**Command reference: AWS CLI calls for the `anthropic-zdr-platform` program on Amazon Bedrock**

These commands request and then enable zero data retention (ZDR) for an AWS account that serves your eligible end customers, meaning your company's customers. They need AWS CLI 2.42.0 or later, a role in the account holding `sts:GetWebIdentityToken` and `sts:TagGetWebIdentityToken`, and a session with an hour or more remaining. Pick a role whose sessions may exceed one hour.

**Enable federation**

```bash
aws iam enable-outbound-web-identity-federation
```

Outbound identity federation lets AWS confirm to Anthropic that the account is yours. A `FeatureEnabled` error tells you it was on already.

**Apply**

```bash
aws bedrock start-trusted-access-program-account-application \
  --program-identifier anthropic-zdr-platform \
  --region us-east-1
```

The response contains an `applicationToken`. A `ResourceNotFoundException` means AWS doesn't offer the program to this account, and your Anthropic account team needs the AWS account ID.

The token belongs at the end of `https://portal.anthropic.com/partner-login/aws#applicationToken=<application token>`. That link is valid for an hour and goes as a secret to the admin who can accept the terms, along with the account ID, the organization to sign in to, and instructions for linking.

**Read the status**

```bash
aws bedrock get-trusted-access-program \
  --program-identifier anthropic-zdr-platform \
  --region us-east-1
```

Run this after the admin has linked the account and accepted the terms. Look for the status `eligible`.

**Enroll**

```bash
aws bedrock put-trusted-access-program-account-enrollment \
  --program-identifier anthropic-zdr-platform \
  --opt-in enabled \
  --region us-east-1
```

Run this only after you have marked your eligible end customers and all traffic that isn't eligible has left the account. A status of `enabled` shows that the account is opted in.